Mei is skeptical by habit. A colleague says that letting Claude loop over a lookup inside a script keeps the conversation smaller, and she wants to see both versions side by side.

The program `02_programmatic_tools.py`, part of the Building blocks code-along in Anthropic's `anthropics/cwc-workshops` repository, gives her that comparison. It demonstrates programmatic tool calling: Claude writes one piece of Python that calls the sample tool `vehicle_route_get` forty times from the sandbox, and only what the script prints returns to the model.

```bash
python 02_programmatic_tools.py
```

Mei notes the tool-call and request counts on the last line. Next she changes one setting and reruns the file:

```python
FROM_CODE = False
```

The README says the answer is the same, but all forty results now land in the context. Comparing the two last lines shows what the change did.